# Runbook: an unattended agent on a Linux host

This runbook covers headless sessions, which run without an interactive terminal interface, started by the Claude Agent SDK for TypeScript.

**Signal: a warning that the sandbox couldn't start.**
Version 0.3.341 added this warning for Linux and WSL, for the case where the sandbox is turned on but can't start. Look for it in the conversation if the output format is `stream-json`, and on stderr in any other case.

**Signal: an extra stderr line about a marketplace or plugin.**
Also from 0.3.341, this line means that something named in managed settings couldn't be installed. It shows up in stdout if your app merges the two streams. Managed plugins missing for this reason are also listed in `plugin_errors` in the init message, which can make an existing check on that field fail for the first time.

**Signal: the run throws and reports `is_error: true`.**
Since 0.3.337, a run ends this way when auto mode, the permission mode with a safety check, could not check an action. Inspect `permission_denials` for entries with `auto_mode_unchecked`. Setting `CLAUDE_CODE_DISABLE_UNCHECKED_ACTIONS_ERROR=1` opts out of this ending.

**Signal: background commands stopped while the session was idle.**
See whether `CLAUDE_CODE_ENABLE_BG_SHELL_PRESSURE_REAP` is set. With this variable, added in 0.3.340, an idle headless session stops its background commands when memory runs critically low.

**Signal: a `task_notification` with `reason: "unfinished_at_resume"`.**
An earlier process left this task unfinished, and the message closes it. Version 0.3.337 added the reason along with `task_type`.